Three prompt versions sit side by side in the notes of a developer building a flat-pack furniture assembly helper on the Claude API. The long version gives good steps slowly. The shortest is quick but forgets to name the screws. The middle one has not been tested, and the developer wants a formula for the correct length.

Tuning a prompt for latency is a balance among prompt clarity, output quality and token count, and finding it might require some experimentation. Fewer input and output tokens make the response faster. Unclear instructions carry a cost, though, since Claude lacks context on the use case and might miss intended inferences.

A practical step is to run all three versions on the same assembly questions, then compare response time and answer quality. The developer removes redundant lines, restores any instruction whose absence hurt the steps, and tries again.